An eligible organization can use Claude's most capable models while Anthropic keeps none of its prompts or responses. In this arrangement the customer supplies its own storage, which receives the Sealed Safety Data, and its own people review Safety Cases. Both pieces are included, and the result counts as Zero Data Retention (ZDR). Anthropic calls this beta offering Enterprise Frontier Safeguards, abbreviated EFS.